**The prepare-the-new-release commands on Docker Compose**

The commands that prepare a new self-hosted Claude Managed Agents release on Docker Compose overwrite the new `.env` and `compose.config.yaml` each time they run. Save your edits to those files, then retry in the same terminal. After a `tar` error, fix the cause and rerun all the commands. After a `keep-names.sh` or `cp` error, do what the error says and rerun only those two, from the old Compose directory. Add database or volume names to the old `.env` only if the error asks. Extracting the archive again would erase any fix to the new `docker-compose.yml`.